**Getting streaming text out of a worker agent**

Showing a worker's answer as it forms takes more than passing `event_deltas[]` on its thread stream in Claude Managed Agents (beta). Replies sent to the coordinator produce no deltas, so the answer must exist as an ordinary assistant message in the worker's own thread before the report goes out. The place to require this is the subagent's prompt: tell it to write the answer out first and then send its report to the coordinator.